**Claude Enterprise Analytics API: two limits of the session rule rollout**

The Claude Enterprise Analytics API had two limits while its November 20, 2026 session rule for Chat and Cowork unified spread gradually across chats. First, the API did not show whether a given chat followed the previous rule or the new one. Second, activity from before the change reached a chat was not recounted, so it kept the counts that the previous rule had produced.